Claude Platform on AWS offers async tools in Claude Managed Agents as a beta, with support for 11 models. Async tools free the agent to continue its work and answer messages before a tool call has returned. The supported models fall into four families:

- Claude Fable 5.2, Claude Fable 5.1, Claude Fable 5
- Claude Opus 5.6, Claude Opus 5.5, Claude Opus 5, Claude Opus 4.8
- Claude Sonnet 5.6, Claude Sonnet 5.5, Claude Sonnet 5
- Claude Haiku 5.5